Availability separates the two sources of Agent Skills on the Claude API. The pre-built Anthropic Skills (`pptx`, `xlsx`, `docx`, and `pdf`) are available to all users. A custom Skill, which a developer uploads through the Skills API, is private to that developer's workspace. Both kinds are folders of instructions, scripts, and resources that extend what Claude can do, and both are named in the Messages API `container` parameter.